Levels 3, 4 and 5 of the dependency map in the `close-management` skill of Anthropic's finance plugin each depend on completion of the level before. Level 3 holds all balance sheet reconciliations (which need all journal entries posted), intercompany reconciliation (which needs both sides posted), adjusting entries from reconciliations and the preliminary trial balance. Level 4 holds the tax provision (which needs pre-tax income finalized), equity roll-forward, consolidation and eliminations, draft financial statements and preliminary flux analysis. Level 5 holds management review, final adjustments, hard close / period lock, the financial reporting package and forecast updates.